**`Argument list too long` from a Python Agent SDK agent**

On Linux, a Python agent built with the Claude Agent SDK can stop with `Argument list too long` without ever contacting the API. The failure happens while the SDK is spawning its CLI subprocess. It occurs when a custom prompt is longer than the OS permits for an argument, since the SDK puts the whole prompt string into one command-line argument. The value to change is the string given as `system_prompt`; switch it to the file form, `{"type": "file", "path": "..."}`.